A karaoke-bar chain's engineer is issuing a TLS certificate so claude.ai can reach an internal documentation server, and nearly types that server's company hostname, `docs-mcp.example.corp`, into the name field.

For an MCP tunnel in Claude Enterprise with "Your own server certificate", the names are built from the tunnel domain, which appears on the tunnel's page in claude.ai. The certificate belongs to the stack's proxy, and it names one of these:

- The wildcard `*.<your-tunnel-domain>`
- The hostname of each route, where a route maps a name to an internal server URL in `values.yaml`

If the domain is `abc123.tunnel.anthropic.com` and the route is called `docs`, the engineer enters either `*.abc123.tunnel.anthropic.com` or `docs.abc123.tunnel.anthropic.com`. Choosing hostnames means listing one for every route. The certificate is issued directly from the certificate authority dedicated to the tunnel, and it must meet all the server certificate requirements.